Identifying a product and billing a customer call for different objects under Claude Platform OAuth, a beta service. So that `auth.claude.com` knows which product is making a request, your Claude organization holds a registration with redirect URIs, a homepage, a logo, a name, and a client ID; that registration is the OAuth app. So that your back end can bill a customer, it authenticates as an account in the same organization that doesn't belong to a human; that account is the app's operator service account.